**Python's `logging` module for local MCP servers**

Python's `logging` module is the way to log from a local MCP server that runs over stdio, meaning an app such as Claude Code exchanges messages with it through standard input and output. The module writes each line right away to standard error, a separate output that apps can display as the server's log:

```python
import logging

logger = logging.getLogger(__name__)

# Inside a tool:
logger.info("Searching rooms")  # goes to standard error right away
```

Use it in place of `print()`.